A freelance translator hears that a new Claude model is arriving and wonders whether her paid subscription will let her try it on a long contract without spending more. The Claude Fable 5.2 launch offers address that. To mark the launch of Fable 5.2 on November 9, 2026, Anthropic gives subscribers on eligible paid plans extra Fable usage for a limited time.

There are two offers, and both begin at launch. Plans and seats that already include Fable models get one to three Fable limit resets, which give back usage already spent on Fable models. Pro plans and standard Team seats, which run Fable models on usage credits, get one week of included Fable models plus one reset. Resets require paid billing in place before 10:00 am PT on launch day. Both offers cover every Fable model: Fable 5.2, Fable 5.1, and Fable 5.